The /signature-request skill in Anthropic's Legal Productivity Plugin branches at its routing step depending on whether an e-signature tool, written as the placeholder `~~e-signature`, is connected. If it is, the skill tells Claude to create the signature envelope or request, set the signing fields and order, add any required initials or date fields, and send the document for signature.